**Exact model IDs accepted for a dream? I'm building an allowlist for our config validator.**

Thirteen IDs are supported for Dreams, the research-preview memory curation feature of Claude Managed Agents on the Claude API:

- Opus: `claude-opus-5-6`, `claude-opus-5-5`, `claude-opus-5`, `claude-opus-4-8`, `claude-opus-4-7`
- Sonnet: `claude-sonnet-5-6`, `claude-sonnet-5-5`, `claude-sonnet-5`, `claude-sonnet-4-6`
- Fable: `claude-fable-5-2`, `claude-fable-5-1`, `claude-fable-5`
- Haiku: `claude-haiku-5-5`

The value belongs in the `model` parameter when you create the dream. Whichever model you name there runs the dreaming pipeline, meaning the process that reads your memory store and session transcripts and writes the reorganized output store. Only these select models qualify, so your validator should match against the list and shouldn't accept any Claude model name by default.